**New to organization webhooks. My create request gets a 400. What should I look at first?**

Read the error message first. In the Claude API's organization webhooks beta, a `url` that breaks the endpoint field rules returns a `400`, and so does a create request that lists no event types. In both cases the message says what's wrong. An organization without a default workspace also gets a `400`.

This Python SDK call, using an Admin API key from `ANTHROPIC_API_KEY`, supplies both a URL and event types:

```python
client = anthropic.Anthropic()

endpoint = client.beta.organization.webhooks.create(
    url="https://example.com/anthropic-webhooks",
    name="Key events",
    enabled_events=["external_key.failed", "external_key.recovered"],
)
```

Two other causes of a `400` are exceeding 32 endpoints and listing an event type that organization endpoints don't accept.